Claude Science is MCP-native, meaning that any Model Context Protocol (MCP) server connects to it. Anthropic's examples are Benchling, an internal laboratory information management system (LIMS), a data warehouse, and a ticketing system. Skills can also wrap internal APIs so that a lab's own tools become first-class. Connectors authenticate as the end user and respect entitlements at the project and folder level, so the agent only sees what the scientist already has access to.